**How do I set effort in the Claude C# SDK?**

*I tried putting `Effort = Effort.High` straight on `MessageCreateParams` and there's no such property. Where does it go?*

One level down. In Anthropic's C# SDK for the Claude API, effort is not a top-level request property. It sits inside the `OutputConfig` object:

```csharp
var response = await client.Messages.Create(new MessageCreateParams {
    Model = "claude-opus-5-6",
    MaxTokens = 4096,
    OutputConfig = new OutputConfig { Effort = Effort.High },
    Messages = [new UserMessageParam { Content = "Hello" }],
});
```

You don't have to wrap the value in anything. The type involved is `ApiEnum<string, Effort>`, and it has an implicit conversion from the `Effort` enum, so assigning `Effort.High` directly compiles.